**Post-incident review: a nightly job failed although it changed nothing**

*Context.* Our script uses the Claude Tag API (beta, Claude Enterprise only, header `anthropic-beta: experimental-claude-tag-2026-10-21`) to resend the instructions of every Bundle each night. A Bundle is the object that holds instructions, repositories, plugins, credentials and domain entries.

*What happened.* Two Bundles returned `400`, even though the text we sent matched the text already stored.

*Wrong assumption.* We expected an identical write to pass. Two Bundle errors refuse even a request that would change nothing, and we hit both.

*First Bundle.* Its `error.details.error_code` was `bundle_on_call`, with the message `bundle_id: the on-call bundle is edited in claude.ai`. This Bundle belongs to our on-call setup.

*Second Bundle.* The code was `bundle_attachment_not_supported`, with this message:

```text
bundle_id: the bundle has an attachment this API doesn't support editing, such as the organization, an environment, a member's account, a project, a member's one-to-one chat with Claude or an Enterprise Grid as a whole; it is edited in claude.ai
```

A shorter message for the same code ends with "its {plugins or credentials} are edited in claude.ai", where the braces mark a part that varies.

*Why the alert was unclear.* The script logged only the HTTP status. All Bundle errors share status `400`, whether the request touches instructions, repositories, plugins, credentials or domain entries, so the status couldn't tell the causes apart.

*Actions.*

- The script now logs the error code next to the status.
- Both Bundles are off the nightly list, and an administrator edits them in claude.ai.
- Our credential cleanup task keeps the second Bundle, because the API can still delete credentials from a Bundle with an unsupported attachment.